Everything is wired up, and Leila, a QA engineer at a travel agency, wants proof that a real request from a chat channel reaches the company's endpoint and is treated as the right caller.

The README of the Claude Tag gateway sample (anthropics/claude-tag-wif-gateway-sample) describes an end-to-end verification. Leila starts a new thread in a channel under the scope that holds the gateway and writes the following, substituting her gateway's address:

```
@Claude call GET /list-services on https://gateway.example.com and tell me what it returns
```

She then opens the gateway's authorization log and confirms that it shows an accepted token whose subject mapped to the expected principal, the identity in her own system that the config assigns to that agent. This exercise covers the successful path. Rejection of wrong audiences, issuers, signatures and expired tokens is what the sample's test suite covers.